**Q: I like giving my best chart a full page so it really stands out. The Anthropic initiating-coverage template is fine with that, right?**

It isn't. The chart guidelines in the initiating-coverage report template, from Anthropic's anthropics/financial-services repository, say charts are embedded in the text and never placed on standalone pages. To draw attention to a key insight, the guidelines call for annotations on the chart itself.

The same guidelines ask for high information density, meaning chart space is used efficiently, and for a mix of chart types to add visual interest. They also call for sparklines, the miniature trend charts that fit inside a table, where appropriate.